**Q: I'm new to chat bots. When someone types a message to the AI-powered Team Chat bot from the Zoom plugin, what actually happens behind the scenes?**

In the architecture laid out by the Zoom plugin in Anthropic's knowledge-work-plugins repository, the user's message first reaches the Team Chat bot as a webhook, which is an incoming request carrying the event. The bot then calls a large language model (LLM), either Claude or GPT, and parses the model's response for intent, meaning what the user wants done.

From there the flow splits into three branches. The bot creates a meeting through the Zoom REST API, gets user info through the REST API, or sends a response in Team Chat. The model's job is to interpret the request, and the bot's own code carries out the chosen action.